# Questions and answers: moving a self-hosted Claude Managed Agents server from `anthropic` to `bedrock`

**Does server-side fallback carry over?**
No. `inference.model_fallback` (`CMA_INFERENCE__MODEL_FALLBACK`) applies only to the `anthropic` provider. There it is `true` by default, and calls include a `fallbacks` field with the header `anthropic-beta: server-side-fallback-2026-07-01`. If a proxy set in `ANTHROPIC_BASE_URL` refuses those with a `400` or a `422`, the server repeats the call without them.

**Does thinking binding carry over?**
Yes. `inference.thinking_binding` (`CMA_INFERENCE__THINKING_BINDING`) works with both `anthropic` and `bedrock`, and defaults to `true` on each. It relates to the server sending a model's earlier thinking back with each call so that the model keeps its reasoning. When it is on, the server sends the `thinking.block_binding` field and the `thinking-binding-controls-2026-08-01` beta. The only other provider that supports it is `gateway` with `format: anthropic-messages`, where it starts as `false`.

**Which Amazon Bedrock API carries the calls?**
`invoke_model`, unless `inference.api` (`CMA_INFERENCE__API`) is set to `messages`, which selects the Claude in Amazon Bedrock (`bedrock-mantle`) endpoint.

**Do AWS permissions depend on that choice?**
They do. Switching to `messages` means that the server's AWS role needs `bedrock-mantle:CreateInference` where it would otherwise need `bedrock:InvokeModel` and `bedrock:InvokeModelWithResponseStream`.

**What happens to model IDs?**
The server adds the text of `inference.model_id_prefix` (`CMA_INFERENCE__MODEL_ID_PREFIX`) in front of each one. The default text is `us.anthropic.`, and it becomes `anthropic.` under `inference.api: messages`. When a particular model needs an exact ID, list it in the file-only map `inference.model_id_overrides`.

**Is the Region required?**
Not with `bedrock`. Without `inference.region`, the server uses the Region that the AWS SDK's default chain finds.